Newcomers to Claude Cowork should skip the jobs they can already finish in five minutes and bring it "the messy, technical problems you've been putting off because they felt like they needed an engineer." That advice came from someone whose own delegation includes email work (classifying messages, drafting, archiving) and multi-step chores such as submitting creator forms and validating YouTube descriptions. The speaker was Matt Brown, Zapier's Senior Manager of Influencer Marketing, in a customer Q&A published by Anthropic.